**Why a freshly started session may lack the approval policy**

A session started after an approval change can still run without that change. With the Claude Managed Agents beta on Amazon Bedrock, two causes lie in how the session was started. The request may name a version of the agent from before the change, or it may supply an override that replaces the agent's tools. In either case the agent update passes the session by. Reviewing the code that creates sessions is therefore one of the steps in moving an existing agent to the `always_ask` permission policy.